# How to prepare SSH hosts for Claude Desktop v19.56994.1

Claude Desktop can run Code sessions on a remote machine over SSH. Release v19.56994.1 (2026-12-22) changed what those hosts needed and what loaded on them.

**1. Match the Claude Code version.** v19.56994.1 bundled Claude Code 2.1.355, and SSH hosts needed that same version. Administrators who installed Claude Code on SSH hosts themselves, or served it from their own mirror, had to add 2.1.355 before computers updated. Until they did, sessions on those hosts might not start. The SSH helper was the same as in 19.39161.1.

**2. Know which build a computer has.** Some computers got v19.56994.0 first, which had Claude Code 2.1.354, and the notes of v19.56994.1 cover it too. Two days later, v20.3155.0 (2026-12-24) bundled Claude Code 2.1.358, with its notes listed under v20.3155.1.

**3. Check plugin skills.** The release made SSH sessions load the same plugin skills as sessions on the person's own computer. Where a plugin's marketplace entry lists only some of the skills in its repository, the unlisted ones may no longer load on SSH hosts. Installing a plugin that lists a missing skill brings it back.

**4. Decide about scripts in remote HTML files.** In third-party (3P) deployments, HTML files in the Code tab's Files pane began to open as a preview, and the preview runs the file's scripts. For SSH and WSL files, the admin setting `disableRemotePreviewScripts` keeps the scripts off. A different setting, `disableNonessentialServices`, turns off previews of local files, and users can turn the behavior off in the pane's menu.